A systems integrator, Dmitri, is building a console for a client who wants to add, view, edit and retire the connectors that go with its Zoom conference room setup. He has to work out the full set of permissions before he starts.

Zoom's Conference Room Connector (CRC) has an API Connector group, and the Zoom plugin in Anthropic's knowledge-work-plugins repository maps each of its endpoints to a granular OAuth scope, meaning the permission string for that call. Getting one API Connector uses `crc:read:apiconnector`, while listing them uses `crc:read:list_apiconnectors`. Creating uses `crc:write:apiconnector`, updating uses `crc:update:apiconnector`, and deleting uses `crc:delete:apiconnector`.

Every one of these ends in a level, either `:admin` or `:master`, so a complete scope looks like `crc:write:apiconnector:admin`. Because the console covers all five operations, Dmitri's plan includes all five scopes, with the list scope counted separately from the get scope.